`TaskStartedMessage`, which the Python Agent SDK emits when a background task begins, has the string fields `task_id`, `description`, `uuid` and `session_id`, plus the optional `tool_use_id` and `task_type`. The `task_type` value gives the kind of task, such as `"local_bash"` for background Bash and Monitor watches, `"local_agent"` for subagents, `"mcp_task"` for background MCP tool calls, or `"remote_agent"`.

```python
@dataclass
class TaskStartedMessage(SystemMessage):
    task_id: str
    description: str
    uuid: str
    session_id: str
    tool_use_id: str | None = None
    task_type: str | None = None
```